The customer flow of the Zoom Cobrowse SDK, as the zoom-cobrowse-sdk skill in the partner-built Zoom plugin (anthropics/knowledge-work-plugins) lays it out, starts when the CDN script loads `ZoomCobrowseSDK`. The page calls `ZoomCobrowseSDK.init(settings, callback)`, fetches a JWT with role_type=1 from the developer's server and calls `session.start({ sdkToken })`. The `pincode_updated` event fires with the 6-digit PIN, which the customer gives to the agent. `agent_joined` fires on the agent's arrival and real-time synchronization begins. The session ends with `session.end()` or when the agent leaves.

```javascript
session.on("pincode_updated", (payload) => {
  console.log("PIN Code:", payload.pincode);
});
session.on("agent_joined", () => console.log("Agent joined"));
```